**Finding out why a subagent went quiet**

A subagent in a Claude Managed Agents (beta) multiagent session can stop working because it needs input or because the session's shared spending cap paused it. One event type covers both, so the type alone does not give the reason. The `stop_reason` field does, with `budget_reached` indicating the cap. Its shape matches the `stop_reason` on the session-level `session.status_idle` event, so a client checks both in the same way. The thread-level event to watch for is `session.thread_status_idle`.